**Runbook: trialing a candidate Claude model behind a feature flag**

*Scope.* A service on the Claude API handles two kinds of traffic, short order-status chats and long returns disputes. The team wants to know whether a different Claude model finishes order-status chats sooner.

**1. Build the candidate path.** Treat the trial as a migration. Apply the candidate model's breaking changes in the flagged code path, or in a test runner, before any timing begins. The candidate has to run as it would ship for its seconds to mean anything.

**2. Read the flag once per conversation.** Evaluate it when the conversation is created and store the chosen model with the conversation record. If the flag were read on every turn, flipping it would move open conversations to another model. That starts their prompt cache (the reusable, already processed prefix) over, and for many pairs of models it drops the earlier model's thinking.

**3. Limit the flag to one traffic type.** Returns disputes can stay on the current model whatever the trial shows, since different kinds of traffic may run different models.

**4. Collect the deciding numbers.** Run the eval on both models and compare seconds per completed task, listing output tokens per task beside each figure. Quick token delivery alone does not settle the question, because a faster model is not automatically a faster task.

**5. Finish the move.** If the candidate wins and the team adopts it, carry out the full migration for that model. Candidates that are not adopted need only the trial-time changes.